**403 statuses in MCP tunnel setup**

A 403 from the setup component of a Claude Enterprise MCP tunnel is handled according to its message:

- `Permission denied`: you stored another API key, or your plan or compliance configuration rules out tunnels. Run setup with a new token.
- `Tunnel management API is not enabled`: contact your Anthropic account team.
- Another message: a new token doesn't help. Check each restriction that your organization uses, including the IP allowlist and Tenant Restrictions.